`browser_toolset_20260801`, Claude Platform's browser use tool for working with webpages in an application-run browser, supports these models, grouped by family:

- Fable: `claude-fable-5-2`, `claude-fable-5-1`, `claude-fable-5`
- Mythos: `claude-mythos-5-2`, `claude-mythos-5-1`, `claude-mythos-5`
- Opus: `claude-opus-5-6`, `claude-opus-5-5`, `claude-opus-5`, `claude-opus-4-8`
- Sonnet: `claude-sonnet-5-6`, `claude-sonnet-5-5`, `claude-sonnet-5`
- Haiku: `claude-haiku-5-5`

Together the five families account for 14 supported model IDs.